With an afternoon set aside for cleanup, the developer of a choir's rehearsal-planning tool wants to replace the ownerless secret it uses for the Claude API. His instinct is to remove the old one first and sort out the rest afterward.

Moving from a legacy workspace key to a personal or service account key runs in the opposite order:

1. Choose the type: personal for a tool that only you run, service account for shared or unattended workloads.
2. Create the key, scoped to the old key's workspace unless more than one is needed. An organization admin creates service account keys.
3. Deploy it where the tool reads its key, usually `ANTHROPIC_API_KEY` or a secrets manager entry. Organization-scoped keys also need the `anthropic-workspace-id` header.
4. Retire the workspace key last: disable it in the Claude Console, confirm that requests succeed, and delete it.